**Timeline of a first turn in the Chat SDK × Managed Agents research analyst**

The sequence below follows a new conversation in `managed-agents/chat-sdk` (anthropics/claude-quickstarts), where Vercel's Chat SDK web adapter fronts a Claude Managed Agents session. The "bridge" is the server code that links them.

**The user sends a message.** `useChat` POSTs to `/api/chat`, and the web adapter opens a response stream that stays open until the handler returns. This first message also becomes the conversation's title: it rides along as `useChat` message metadata and the bridge saves it with `sessions.update()`, so the sidebar and the Console describe the chat the same way.

**A second stream is held for the turn.** The bridge keeps an Anthropic SSE stream open, requested with `event_deltas: ["agent.message"]` in `src/managed-agents.ts`. No Anthropic webhook, platform webhook or `ANTHROPIC_WEBHOOK_SIGNING_KEY` is involved.

**Within seconds.** The acknowledgment renders. Each agent message arrives as `event_start` (the id its buffered message will carry), a run of `event_delta` text fragments, and the buffered `agent.message`. The bridge opens `thread.post(asyncIterable)` at the start, pushes each fragment through, and closes on the buffered event.

**During research.** A separate activity feed shows progress. An `agent.thinking` event there is start-only: it says that the model is reasoning and does not say what about.

**Minutes later.** The brief lands on the same response as its own text part.

**At a clean end.** The bridge posts the tool-call trace, a message fenced with the label `tools` (`toolsFence` in `src/brief.ts`). It lists each `agent.tool_use` by name and input hint, with failures marked from `agent.tool_result`. The page shows it as a collapsed list in plain text, because tool inputs can quote pages that the agent read.

**After a reload.** The trace was never stored, so `/api/history` derives it again from the event log.